Six months after setup, a company has renamed a board committee, added a jurisdiction and connected a new tool. Its legal ops lead wants to update the saved settings without guessing how.

In the corporate-legal plugin from Anthropic's claude-for-legal repository, those settings live in the practice profile, a plain text file she can read and edit directly:

```
~/.claude/plugins/config/claude-for-legal/corporate-legal/CLAUDE.md
```

A direct edit suits quick changes such as a new threshold, an added jurisdiction or a renamed committee. Larger changes use flags on the interview command:

```
/corporate-legal:cold-start-interview --redo
/corporate-legal:cold-start-interview --module [m&a | board | public | entities]
/corporate-legal:cold-start-interview --check-integrations
```

`--redo` runs a full re-interview. `--module` adds or refreshes one module, chosen from the four listed. `--check-integrations` re-checks what is connected. In her case, she edits the committee name and jurisdiction by hand and runs `--check-integrations` for the new tool.